Not every change to personal settings counts as an account event in the Compliance API Activity Feed. Some of these entries name an organization in `organization_id`, which makes them that organization's activities and exempts them from the account-level rules, namely recording only for verified email domains and reading only with a parent organization key. The rest have `null` in that field and follow those rules. Both kinds share the type `claude_user_settings_updated`.